One customer's usage can get a whole organization restricted or banned on the Claude API. That exposure exists when a company sends requests for the customers of its product or platform, called end customers, and Anthropic has them all tied to the one organization. The missing piece in that situation is user profiles, the feature that separates each end customer's traffic from the rest.